**A session's advisor is fixed at creation**

The advisor of a Claude Managed Agents session (beta header `managed-agents-2026-04-01`) is the stronger model that the session's primary thread consults mid-turn, taken from the `{"type": "advisor", "model": ...}` entry in the agent's `multiagent` roster. It is set when the session is created and stays the same from then on. Changing the advisor on the agent applies to sessions created after the change, while a session already running is unaffected.